Rendering messages, managing users and configuring the component are among the topics a developer may raise when working with dxChat, the DevExtreme Chat component. For such requests in Angular, React, Vue, jQuery or ASP.NET Core Controls, the Dx Devextreme plugin that DevExpress made for the Claude marketplace supplies a skill named devextreme-chat.